**Q: What log severities does MCP support?**

Eight. The Model Context Protocol (MCP) type `LoggingLevel` expresses the severity of a log message as one of these strings: `"debug"`, `"info"`, `"notice"`, `"warning"`, `"error"`, `"critical"`, `"alert"` or `"emergency"`. They correspond to the syslog message severities specified in RFC-5424, so the names will be familiar if you have worked with syslog. Note the spelling `"warning"` rather than a shortened form.

One caveat before you build on it: `LoggingLevel` is deprecated as of protocol version 2026-07-28, under SEP-2577. Deprecated does not mean gone, because the type stays in the specification for at least twelve months, and it is tracked in MCP's deprecated features registry.